A model that shows in Claude.ai may be missing from the list in the PowerPoint add-in. One reason is curation, since only the models best suited to Office tasks are offered. Another is the organization's model access settings, under which the user's role must permit the model. If the add-in connects via Amazon Bedrock, Google Cloud Vertex AI, Microsoft Foundry, or an LLM gateway, that platform and the admin's configuration determine the list, and Claude.ai model access settings do not. These rules describe Claude for M365, including Claude for PowerPoint.